**I'll just delete the advisor tool to get past the async error. That's risk-free, isn't it?**

Not entirely. The Messages API error `cannot be used as an advisor in a request that uses async tools` means that the advisor tool's `model` lacks async tool support, and it has two fixes: set that `model` to an advisor model that supports async tools, or remove the advisor tool from `tools`.

If `messages` contain thinking blocks, either change can fail the prefix check, so neither is guaranteed to be harmless in a conversation already under way. Removal also comes with conditions of its own, so review the advisor tool's rules for multi-turn conversations before you take it out.